Claude Opus 4.8 requires less frontend design prompting than previous models to avoid the generic patterns that users call the "AI slop" aesthetic. With earlier models, Anthropic recommended a lengthier prompt snippet in the frontend-design skill. Claude Opus 4.8 generates distinctive, creative front ends with more minimal prompting guidance.